A single request leaves the MUG-7 question unanswered in Anthropic's inventory agent tutorial for the Claude API: `claude-opus-5-6` asks for the product record, and the program never supplies it. That happens in the first Python version, which appends `{"role": "user", "content": question}` and sends one request. Finishing the job takes repeated requests with tool results added between them, so the second version of `ask()` loops over `send()`, the function that calls the API:

```python
while True:
    response = send()
    messages.append({"role": "assistant", "content": response.content})
    if response.stop_reason != "tool_use":
        break
```

Running the calls and appending their results follows inside the same loop.